To keep Claude Managed Agents sandboxes away from a Kubernetes cluster's API endpoint, such as `203.0.113.10/32`, and from your own ranges outside the private ranges, list those addresses in `egress.clusterCIDRs`, or set `egress.clusterIsPrivate: true` where that takes their place. This is one of three required settings of the `cma-sandboxes` Helm chart. The other two state where the Claude Managed Agents server is (`egress.cmaServer`) and what kind of cluster you run (`platform`): `gke` with the Agent Sandbox add-on, `eks`, or `generic` for anything else on the upstream controller.